A procurement agent on the Claude API compares dozens of supplier parts. Its lookup tool accepts one part ID, and its search tool returns a short page, so a heavy comparison turns into a long series of model calls and takes a long time to finish.

Redesigning the tools to return more per call is the lever here. A lookup that accepts several IDs at once, or a search that returns bigger pages, lets the task complete in fewer model calls. Each call avoided is one less time to first token, the delay before a call's output begins.

Larger results have a cost that the developer must weigh. They add input tokens and make the agent's context grow, and every uncached input token adds to time to first token on each call that sends it. The page size should be balanced against that growth and tested on an eval.